**Q: I've never set up a server and Docker confuses me. I assume I'd still have to learn that stuff before putting my project online with Ample Computer?**

No. According to its listing in the Claude marketplace, Ample Computer, a hosting plugin for Claude, doesn't require you to set up servers, Docker or a cloud dashboard. There are two ways to begin: describe to Claude what you want to build, or share code you already have. From there Claude deploys the project and publishes it online with a live web link. The listing sums up the arrangement as website and app hosting that Claude runs for you, so the deployment work falls to Claude.